Memory use on a developer's Model Context Protocol (MCP) server climbs all week until he restarts it. He traces the growth to a home-made table with one entry per connected client, some of which never get removed.

That table is per-client session state, and SEP-2575, "Make MCP Stateless", created on 2025-06-18, names it as the server-side burden of stateful MCP. Server developers must write logic to create such state, manage it and eventually garbage-collect it, meaning clear it out once it is no longer needed. The SEP calls this a common source of bugs and memory leaks. Its proposal, letting each request be processed independently with no state-establishing handshake, was meant to simplify server-side logic. Before removing the table, he should read the current MCP specification, because the Final SEP does not reflect later changes.